Two weeks before a sale is due to complete, a transaction paralegal keeps hearing the same question from the partner: what is still holding this up? Her list of open items goes stale whenever the review team finds something new.

The closing-checklist component of the Corporate Legal plugin, listed in the Claude marketplace, is built around that question. The listing sums it up as "What's blocking close" and says it maintains the closing checklist with status, critical path, and days to close. The critical path is the chain of items that determines when the deal can finish. The listing also describes the component as self-updating: it ingests new items from diligence findings and from schedule builds, and it tracks their status. That feature addresses the paralegal's stale list, since fresh findings feed into the checklist itself.